**Q: I've always started Claude's reply for it to force a multiple-choice letter. That trick works on every model, doesn't it?**

No, it depends on the model. The technique is called prefill: the final entry in the Messages API `messages` parameter uses the `assistant` role, and the response continues immediately from that content, which constrains part of the response.

```json
[
  {"role": "user", "content": "What's the Greek name for Sun? (A) Sol (B) Helios (C) Sun"},
  {"role": "assistant", "content": "The best answer is ("}
]
```

On models that don't support prefill, creating a message that ends with a partial `assistant` response returns a 400 error. Confirm that your chosen model supports prefill before using it, including in the `params` of Message Batch requests.